# Questions and answers: handing work to the background in Claude Code

A background session is a Claude Code conversation that keeps running with no terminal attached. Agent view, opened with `claude agents` and currently in research preview, shows each one as a row.

**I typed a task into agent view without naming a path. Where does it run?**
By default it runs in the directory you launched agent view from.

**Does the selected row ever change that?**
Yes, when the list is grouped by directory (`Ctrl+S` switches between state and directory grouping). The prompt is then sent to the selected row's directory, which lets you pick a group and dispatch into it without typing the path again.

**I'm already mid-conversation. How do I get that work into the background?**
Two commands do it. `/background` sends the conversation itself and releases your terminal. `/fork` sends a copy and leaves you working in the original.

**Will the fork's findings show up in my original conversation?**
Not on their own, because the two are independent after the fork. In sessions with cross-session messaging enabled, Claude on either side can explicitly send the other a message.

**What if I quit while a subagent or workflow is still running?**
For some kinds of background work, including those two, a `Background work is running` dialog warns you that the work stops. Selecting `Move to background and exit` has the same effect as `/background` and returns you to the shell. When agent view is turned off, the dialog doesn't offer that option.